**Where are the docs for the Merchkit plugin for Claude?**

The full documentation is at https://docs.merchkit.com/developers/mcp, the address that Merchkit gives in its Claude marketplace listing. The marketplace page itself is a summary. It describes Merchkit as an AI-Native product catalog built for agentic commerce, outlines what you can do once it is connected to Claude, states that a Merchkit account is required, and names the plugin's tools. For anything beyond that overview, the listing points you to the docs.merchkit.com address as the full documentation.